**We never set up workspaces, so I figure `anthropic-workspace-id` won't appear in our Claude API responses. Correct?**

No, it appears anyway. The `anthropic-workspace-id` response header is present even when the workspace is your organization's default workspace. Its value is the ID of the workspace that the request's credential resolved to:

```
anthropic-workspace-id: wrkspc_01AbCdEfGhJkLmNpQrStUvWx
```

Claude API responses also include `anthropic-organization-id`, which holds the ID of the organization that the credential belongs to. Read together, the two headers tell you which organization and which workspace stood behind a given call. The same name, `anthropic-workspace-id`, also exists as a request header, which you send with a Developer API key scoped to the organization.